**Getting local files to a Managed Agents agent**

A file on a developer's disk reaches a Claude Managed Agents session in two stages: it is uploaded to obtain an ID, and the ID is then mounted when the session is created. The upload has to come first, and it goes through the Files API, which the Anthropic Python SDK exposes as `client.beta.files.upload`. Here a test file is uploaded and its ID is placed in a resource entry ready for mounting.

```python
from pathlib import Path
from anthropic import Anthropic

client = Anthropic()

test_file = client.beta.files.upload(
    file=("test_calc.py", Path("test_calc.py").read_bytes(), "text/x-python")
)
resource = {"type": "file", "file_id": test_file.id, "mount_path": "test_calc.py"}
```